Finding out which security control a Security posture attestation change belongs to means reading one field of the Activity Feed record in Anthropic's Compliance API. The value looks like `oauth_conditional_access` and is meant to be handled as an opaque string. That field is `control`:

```json
"control": "directory_sync_enabled"
```

It sits beside `action`, `status`, `previous_status`, and `review_date`, the other four string fields that an `org_security_control_attestation_updated` activity carries beyond the standard Activity fields.